**Q: Any harm in copying the full `build-report.mjs` into my project so the Claude API skill's eval always gets the richer report?**

Yes, so don't do it. The full builder is used only when it exists next to `build-report-lite.mjs` in the extracted skill directory, the base directory shown when the skill loaded. Otherwise the lite builder runs. A `build-report.mjs` found in the project, copied into it, or turned up anywhere else should never be executed. The reason is that a report builder runs unattended every round under the user's standing approval. The skill directory sits outside the project, where a write still goes through a permission prompt, while a write to the working directory can land silently.